Claude for Work is the name Anthropic uses for an organization's Team or Enterprise plan. It belongs to Anthropic's commercial products, a group that also includes the Anthropic API. Claude Free, Pro and Max are consumer products instead, and that remains true when an account on one of those plans uses Claude Code. Privacy information for the consumer products is documented separately from the information that covers Claude for Work.